**The dedupe command in anthropics/claude-code and its two scripts**

Claude Code is Anthropic's agentic coding tool, and its GitHub repository, anthropics/claude-code, contains a command file at `.claude/commands/dedupe.md`. The file is a set of written instructions for Claude. Its task is to take a given GitHub issue and find up to 3 other issues that are likely duplicates of it.

The file opens with frontmatter, the block of settings between two `---` lines at the top:

```
---
allowed-tools: Bash(./scripts/gh.sh:*), Bash(./scripts/comment-on-duplicates.sh:*)
description: Find duplicate GitHub issues
---
```

The `allowed-tools` line names two Bash tools, both of them scripts in the repository. One, `./scripts/gh.sh`, is the route to GitHub. The other, `./scripts/comment-on-duplicates.sh`, is the comment script that posts the duplicates.

The notes at the end of the file state the same limit in prose. Claude is told to interact with GitHub through `./scripts/gh.sh` rather than through web fetch or raw `gh`. It is also told to use no tools beyond that script and the comment script, and the file gives other MCP servers and file edits as examples of what is ruled out. Much of the command's work is handed to agents that Claude launches, and the notes carry the instruction "be sure to tell this to your agents, too".

The comment script is called in the last of the command's five steps, with a placeholder for each duplicate:

```
./scripts/comment-on-duplicates.sh --potential-duplicates <dup1> <dup2> <dup3>
```